# Design note: the reasoning behind MCP's governance procedures

SEP-2085 (created 2025-12-05, Final, and kept as a record of the accepted design) gave the Model Context Protocol (MCP) project rules for replacing a Lead Maintainer and for amending its governance. Each rule has a stated purpose involving the two roles concerned, Lead Maintainers and Core Maintainers.

**Continuity comes first.** When at least one Lead Maintainer stays on, the remaining Lead Maintainers name the successor, using a majority vote if there are several. They keep governing until the appointment, so the departure does not interrupt the project.

**A fallback prevents a vacuum.** Should every Lead Maintainer depart, the Core Maintainers have clear authority to select new leadership. Their 30-day limit makes succession prompt and still leaves room for deliberation. Two-thirds voting during the gap means that major decisions in a transitional period carry broad support.

**Amendment balances stability with adaptability.** Before this proposal, the governance document had no defined way to be amended, which risked ad-hoc edits with little community input or unclear authority. The procedures were set during a period of stable leadership to ensure continuity. Four choices shape the amendment process:

- Proposal authority is limited to Lead Maintainers. This avoids churn from frequent proposals and lets those with the deepest investment in the project drive necessary changes.
- Approval takes two-thirds of Core Maintainers, so an amendment has wide backing among the people actively governing MCP.
- A comment period of at least five days lets affected parties review a proposal and respond before the vote.
- Votes are recorded, which provides accountability and a lasting history of governance decisions.